**Q: Our hospital already has a BAA with Anthropic, so we're fine to let Claude into the Slack channels where nurses discuss patients, right?**

No. Claude Tag, the Claude app that works in Slack channels, is not covered by Anthropic's Business Associate Agreement (BAA). A healthcare organization can use Claude Tag only for work that doesn't involve protected health information (PHI), and it does so through configuration: PHI must never enter a channel, direct message, or connected tool that Claude can read. Channels where staff discuss patients fall outside that boundary, so Claude has to be kept away from them. Anthropic's guidance on this configuration is not legal advice, so have your legal and compliance teams review your setup before you turn Claude on.